**Q: Our scripts run `claude -p`, and they pick up an MCP server from the repo's `.mcp.json` that I don't want there. With no approval prompt to decline, how do I stop it?**

Claude Code loads project-scoped MCP (Model Context Protocol) servers without asking in `claude -p` runs, Agent SDK sessions, and cloud sessions outside a project's threads, but you can still exclude them. To target that one server, add it to `disabledMcpjsonServers`; the block applies in every permission mode. For a broader approach, leave out project settings altogether with the `--setting-sources` flag, or with the `settingSources` option in the Agent SDK. Keep in mind that the second route excludes project settings entirely, not only the unwanted server.